Someone at a property management company triples their Claude Enterprise spending in a week, and the fixed-dollar alert stays silent because the total is still modest. The developer needs an alert on change, not size.

Pull two weeks of per-member daily cost from the Usage and Cost Analytics API (scope `read:analytics`) and group rows by `group.actor.user_id`. Sum each member's most recent 7 days and prior 7 days, then flag anyone whose recent week exceeds the prior one by a chosen multiple, for example three. Cost for recent days can still change and the last day might be partial; moving both `starting_at` and `ending_at` 1 day earlier leaves that day out.

For flagged members, contact them or adjust the cap with the Spend Limits API's `POST /v1/organizations/spend_limits`, which needs `write:spend_limits` on an Enterprise Admin API key and is unavailable to Claude Platform (Claude Console) organizations.